An analytics engineer has spent a year defining revenue and retention metrics in dbt. Now that colleagues build dashboards by asking Claude, he dreads retyping every definition so that their charts match the official numbers.

He doesn't have to retype them. In Claude Data, certified queries (beta) are the official queries that a data team has approved for Claude to reuse. The team can certify queries directly in Claude, or it can use the definitions it already has in dbt, Looker, or Cube through existing MCP connectors. He should also know who can certify: anyone with write access to a Data artifact can do it. Certified queries are on by default on Team plans and off by default on Enterprise plans.